`betas` is an optional argument (List of String) of the `anthropic_beta_claude_tag_bundle` data source in the Anthropic Terraform provider. Its values are sent in the `anthropic-beta` header. They are added to two other sources of values for that header: `experimental-claude-tag-2026-10-21`, which the data source always sends, and the provider's own `betas`. In the example, the list entry is a placeholder.

```hcl
data "anthropic_beta_claude_tag_bundle" "example" {
  bundle_id = "capp_..."
  betas     = ["<additional value>"]
}
```